**I work in clinical genetics research and I'm trying to work out what I could ask on the genomic side. Am I right that the Helix GenoSphere plugin for Claude can give me carrier counts for a gene?**

Yes, that is one of its stated capabilities. With the Helix GenoSphere plugin, listed in the Claude marketplace, you can query carrier counts at the gene level, and you can query pathogenic variants as well. It also lets you determine target genes on curated panels. These queries run against Helix GenoSphere™, which the listing describes as a research dataset of more than 500,000 exome-sequenced participants. Keep in mind that, according to the listing, all responses come back aggregated and statistically de-identified, with small groups suppressed.